The number of calls an agent makes to the Claude API for one task can be held down by enforcement and by notice. Enforcement comes from the application's code, not the API, and ends the loop at a fixed count without the model seeing that count; this is a cap on calls per task, a stop. Notice is text shown to the model warning that the loop is about to end, with no force behind it; this is a last-call message, a signal.